A pharmacy chain's cloud admin is granting reviewers access inside the Google Cloud Storage bucket that the chain holds for a stock-reorder assistant. He copied a path that starts with the organization ID alone and asks the vendor's developer to confirm it.

The path is one level short. In a customer's Google Cloud Storage bucket for Enterprise Frontier Safeguards (EFS) on Claude Platform, folders sit under:

```
<organization ID>/<user profile ID>/
```

General EFS instructions show `<organization ID>/`, which doesn't apply to this case. The longer prefix covers three things: the access that the customer grants reviewers, the `safeguards-data/slab/` folder, and the `review-responses/` folder, where Anthropic reads the customer's responses to Safety Cases. The developer sends the admin the chain's user profile ID, so that he can redo the grants and place responses under the full prefix.